**Q: Won't Claude lose track of its tools if my system prompt never mentions them? I've always summarized each one up top.**

The definitions reach the model either way. Tool schemas passed in `tools` already render into the Claude API request, so a prose recap in the system prompt says the same thing a second time and only inflates the prefix, the opening part of the request that goes out on every call. Delete the summaries. Because this edits `system`, apply it to new conversations where you can. A conversation already in flight gets a restarted prompt cache and, on models that run the preserved-thinking check, invalid thinking blocks in its history. Rerun your eval afterward to confirm that quality held.